**Q: All our exports land in one folder, so in Claude for Manufacturing I can cover them with a single clock row and fix any time offset I find, right?**

No on both counts. The `### Source clocks` table in the plugin's config profile records each data source's timezone and observed skew, and it requires one row per source, always. Two exports in the same folder can carry `-04:00` and `+00:00`, and a merged row would hide exactly that difference. A source nobody has asked about yet still gets its own row, marked "not checked":

```markdown
| Quality export | America/New_York | no, naive | not checked | — |
| Planning export | America/New_York | no, naive | not checked | — |
```

A non-zero skew, such as `+1h vs NetSuite`, stays in the table. The profile treats it as a finding and does not correct it away.